Months ago, the developer of a crossword app put `ANTHROPIC_API_KEY` in a shell profile so the clue generator would always run. Today she signs in with the `ant` CLI, gets an access token, and tries to remove a former teammate from the Claude Console organization through the Admin API. The answer is a 403 with `api_key_sensitive_actions_disabled` in `error.details.error_code`, as though she had no token.

The old variable is the cause. When an access token and `ANTHROPIC_API_KEY` are both set, the SDK and the `ant` CLI choose the API key. Removing a member is a sensitive action (a request that can change access, weaken protections or move data), and by default API keys can't perform those. She clears the variable first:

```bash
unset ANTHROPIC_API_KEY
```

Then she resends `DELETE /v1/organizations/users/{user_id}` with the access token, which needs the `org:admin` scope.